**Finding number one can arrive before measurement starts**

A proxy, a serializer or SDK middleware may change conversation history without anyone intending it, and on a preserved-thinking model like Claude Fable 5.2 such a change invalidates later `thinking` blocks. It can surface during the initial wiring test, when a request meant to be identical to the original history still loses a block at the Claude API. The right move is to stop and log it as the first prefix break. The request that exposes it is the honest replay of the Python `drop_block_probe.py` self-test.